**We want the agent's tools next to our internal build servers. If I go self-hosted in Claude Managed Agents, does the entire agent move over to us?**

Only the tool execution moves. A self-hosted sandbox is an environment created with this config:

```ts
config: { type: "self_hosted" }
```

It is the right pick when tools have to execute in your own infrastructure instead of Anthropic's: `bash`, file operations and code then run in a container that you control. The agent loop stays with Anthropic, so the deployment is split between the two sides and is never fully on your machines. Plan for two other differences from a `cloud` environment: the `networking` block doesn't apply, as you control egress, and mounted resources and memory stores behave differently.